**Stating whether a bootstrap response is flat or nested**

Claude Desktop accepts configuration from a bootstrap server in two formats. The flat one, bootstrap-config-v1, puts managed-configuration key names at the top level. The nested one, bootstrap-config-v2, is what the app's own JSON export produces. Left to itself, the client looks at the document's shape and assumes version 2 when it finds any cluster key, or version 1 when it finds none. To declare the format explicitly, a server adds the optional integer `$schemaVersion`, set to `1` for flat or `2` for nested:

```json
"$schemaVersion": 2
```